A Claude for Government tenant administrator running several active organizations can see on one card which are marked **Ready** and which step blocks each of the others. That card appears when the tenant has more than one active organization; a tenant with just one sees that organization's checks merged into the list of tenant-level checks. Both layouts belong to the tenant admin portal's **Readiness** page.